**Q: MCP connector on/off control: where is it, who can change it, what's the default?**

Look for **Allow access to the MCP connector** on the Capabilities page of the Claude Console, at platform.claude.com/settings/capabilities. An organization admin can switch it off. It starts out on, so the MCP connector (the beta feature that links Messages API requests to remote Model Context Protocol servers through `mcp_servers`) is allowed until someone changes it.

A change isn't necessarily instant, since it can need up to an hour to apply. The setting also exists on only three platforms: the Claude API, Claude Platform on AWS, and Claude Models on Google Cloud (Anthropic managed). Microsoft Foundry offers the MCP connector in beta but is not among the platforms with this setting.